**The improved translator is never called**

After rewriting the translator agent's prompt and applying it, a developer of a subtitling service finds that the lead agent still delegates to the old translator. The Terraform entry reads:

```hcl
predefined_agents = [
  { agent = { id = anthropic_beta_agent.translator.id } },
]
```

Leaving out `version` does not mean "always latest" in the Anthropic Terraform provider. In a `predefined_agents` list, which names the agents that an `anthropic_beta_agent` can delegate to or use in workflows, an ID-only entry gets the latest version at its first apply. It then keeps that version when the agent publishes a new one. It picks up the latest again only when its position in the list changes, for example when an entry above it is added or removed.

To follow every change, add `version = anthropic_beta_agent.translator.version` to the entry. To hold one version regardless of order, write a literal `version`.